**The three-part quotation example for Claude Fable 5.1**

A three-part quotation example is one complete demonstration placed in the system prompt to correct how Claude Fable 5.1 summarizes documents. Its parts are the user's request, a correct response to that request, and a single sentence explaining why the response is correct. The example targets a specific habit: Claude Fable 5.1 is more likely than Claude Fable 5 to repeat passages of the text it summarizes without marking them as quotations. One example is what the fix calls for, and it should be complete, with all three parts present.